**Q: Moved to a new project. How do I make its login the one `ant` uses when I don't specify anything?**

Activate that profile. The `ant` CLI for the Claude API stores each login as a named profile, and `ant profile activate <name>` switches the default. To inspect what you have first, `ant profile list` prints the profiles and marks the active one with `*`.

```sh
ant profile list
ant profile activate new-project
```

The default profile comes last in the credential order of `ant`. An exported `ANTHROPIC_API_KEY` or `ANTHROPIC_AUTH_TOKEN` still overrides it, and so does a profile named by `--profile` or `ANTHROPIC_PROFILE`. After switching, `ant auth status` shows which credential source and profile won.